Writing internal communications of all kinds, in the formats that the user's company prefers, is the job of a skill that Anthropic publishes on GitHub. Skills are folders of instructions, scripts and resources that teach Claude to complete specific tasks in a repeatable way. The one devoted to a company's internal writing describes itself as "A set of resources to help me write all kinds of internal communications." It is named internal-comms, and it can be found in the anthropics/skills repository at the path skills/internal-comms/SKILL.md.